A document controller trimming a long investigation report wants to delete the tests that turned up nothing and file the skipped ones under the same heading. The root-cause-capa skill in Anthropic's Claude for Manufacturing plugin rules out both edits. It distinguishes three states for a pattern check: it came back clean, it found something, or it could not run. Collapsing them misleads, the skill says. A check that ran and found nothing is evidence and belongs in the appendix. The skill's example is that "Failures did not cluster by shift or by operator" is what makes clustering by material lot meaningful. Claude is therefore to report the clean checks alongside the ones that triggered, and to report separately any check that could not run, such as the maintenance check when timestamp alignment fails.